**Support thread: Claude Code numbers for a company on the claude.ai Team plan**

*Question.* Our engineers log in to Claude Code with their claude.ai Team plan accounts. Can I script a usage report with the Claude Code Analytics API?

*Answer.* Two things stand in the way. The Claude Code Analytics API belongs to the Admin API, which isn't available to organizations on the claude.ai Team plan. Separately, usage from a subscription sign-in (Pro, Max, Team or Enterprise, for example) is credited to the person's claude.ai organization, and the Claude Code Analytics API doesn't return it.

*Question.* Where can I look at the activity, then?

*Answer.* Start with the Analytics dashboard in claude.ai. Team and Enterprise plans both include it, and it is one of the ways to track this subscription-based Claude Code usage.

*Question.* A colleague mentioned the Claude Enterprise Analytics API. Would that give us programmatic access?

*Answer.* Only if you are a Claude Enterprise organization. That API reports Claude Code activity for Enterprise organizations, authenticates with an Analytics API key rather than an Admin API key, and is offered on no other plan, so Team is excluded.

*Question.* Is there any way to get the data out for our own tooling?

*Answer.* Set up OpenTelemetry export from Claude Code. It has no plan restriction, so it can cover Team sign-ins and also a contractor on Pro or Max. If you later want custom metrics, alerting or real-time monitoring, the OpenTelemetry integration is the option to consider for those as well.